**My manager thinks response speed on the Claude API only matters for chat UIs. Are there other cases where it's worth optimizing?**

There are. Anthropic's "Latency Optimization on the Claude API" cookbook names three kinds of situations. The first is a real-time product experience, such as a call center voice agent. The second is a time-sensitive dependency: a fraud check, for example, has to clear before payment authorization times out. The third is a result that loses value the longer it takes, such as a summary of an earnings call that traders need before the market reacts.

The fraud check and the earnings summary are not about chat responsiveness. In those cases the pressure comes from another system's timeout or from how quickly the information goes stale.